**Matching an MCP notification to its subscription**

A Model Context Protocol (MCP) 2026-07-28 client that opens a stream with a `subscriptions/listen` request needs to know which subscription an incoming notification belongs to. The server supplies the answer by repeating that request's JSON-RPC ID in the notification's `_meta` metadata, and it MUST do so for each notification that travels on the stream. The key that holds the ID is `"io.modelcontextprotocol/subscriptionId"`. The schema types it as optional because it is absent from notifications that no subscription stream delivers; progress notifications for an in-flight request are one such case.